**Why a script sees a variable that it never exported**

A script reads an environment variable that it never set, or its command starts in a directory that it never entered. A different script probably left that state behind. Later the same value may be gone, since a restart of the shell can happen at any moment. Both effects come from the thread's shared shell: in cloud environments of Claude Managed Agents with async tools, a beta feature, all scripts of one thread use it. Scripts shouldn't rely on state that carries over this way.